Updating a site's theme content, looking up contacts and products, and managing offers are tasks that Claude can take on for a Kajabi business. The same goes for putting out landing pages and blog posts, writing drafts of email sequences and broadcasts, and assembling coaching products and courses. All of these abilities come from one Claude marketplace integration, the Kajabi connector.